**Prompt caching savings reported for the 737-chunk dataset**

Prompt caching on the Claude API allows a document sent with many requests to be read from cache after it is first written. The Claude Cookbook guide "Enhancing RAG with Contextual Retrieval", published September 13, 2024, reported its effect on contextualization, the step where Claude writes a short context for each chunk. On the guide's 737-chunk codebase dataset, 70-80% of input tokens were read from cache, and an ingestion job of about $15 dropped to about $3. These figures describe that dataset as reported on that date.